The `skills` keyword argument of `client.beta.agents.create` in the Python SDK expects a list of dicts, one per skill to attach to a Claude Managed Agents (beta) agent. Each dict carries `type` and `skill_id`, and `version` is optional. The first dict below names a pre-built Anthropic skill, and the second gives a custom skill's Skills API ID.

```python
agent = client.beta.agents.create(
    name="Financial Agent",
    model="claude-opus-5-6",
    system="You are a financial analysis agent.",
    skills=[
        {"type": "anthropic", "skill_id": "xlsx"},
        {"type": "custom", "skill_id": "skill_abc123", "version": "latest"},
    ]
)
```